An online tea merchant named Idris knows what his ads cost, but he also wants to see what visitors do on his site, how it shows up in unpaid search, and whether his tags and product listings are in order. He wonders if one tool inside Claude can reach those services as well as the ad accounts.

The OG Ads Manager plugin in the Claude marketplace goes beyond ad platforms. According to its listing, it also lets users report on and manage four other services from Claude: GA4 (Google Analytics 4), Search Console, Tag Manager and Merchant Center. These sit alongside nine ad platforms, among them Google Ads and Meta Ads. Idris can therefore use a single plugin for the paid side and for these four services. In OG Ads Manager, data reads run without a preview, while changes to an ad account, a website or public content wait for his confirmation.